Stitching aerial photos into a site map takes a drone survey firm's server a long while. One afternoon the finished map's details are posted back to the agent and the request returns a 503. The developer hesitates: perhaps the first attempt got through, and a repeat would confuse the agent.

For a Claude Managed Agents (beta) session with async tools, where the agent keeps working while tool calls stay open, the answer is to resend. When the request carrying `user.custom_tool_result` fails with a network error, a 429 or any 5xx status, the client sends the result again. The call keeps waiting until it has a result, so giving up would leave it open. If the first attempt did arrive, the second result has no effect on the call. Only the send is repeated; the stitching job itself runs once.